**Q: Ballpark, how many tokens does a fetched page or PDF turn into?**

For content retrieved with the web fetch tool on the Claude API, these are typical figures:

| Content | Size | Approximate tokens |
| --- | --- | --- |
| Average webpage | 10 kB | 2,500 |
| Large documentation page | 100 kB | 25,000 |
| Research paper PDF | 500 kB | 125,000 |

One research paper of that size uses about as many tokens as fifty average webpages. Web fetch adds no charge beyond standard token costs, so these counts and your Claude model's token prices give you the estimate. If the upper end is more than you want to spend, cap the fetched content with the tool's `max_content_tokens` parameter.